A policy Q&A bot, a pre-call briefer and a contract generator are examples of AI tools aimed at one team's particular need and working on an organization's own internal data. They are named under "Internal AI assistants" in the Claude Marketplace listing for Base44, the app-building platform on which a team can build such tools for itself.